**Keeping key fetches off the event loop in a Python MCP server**

A blocking network call inside an async method ties up the event loop. Token verification in a Model Context Protocol (MCP) server written with the Python SDK contains such a call: looking up the key that signed a JWT can require PyJWT's key client to fetch keys, and it blocks during that fetch. The async `verify_token` method therefore awaits the lookup via `asyncio.to_thread`, passing the method and its argument separately.

```python
import asyncio

# self.jwks_client is a jwt.PyJWKClient
signing_key = await asyncio.to_thread(
    self.jwks_client.get_signing_key_from_jwt, token
)
```